A systems engineer at a university lab has told the desktop app to use the lab's startup script for coding sessions, and now she needs a place to say which script that is.

For Code sessions in Claude Desktop on 3P, the corporate launcher (the organization's program that starts Claude Code) is named in Claude Code's managed settings. She can use either of two forms: the `processWrapper` setting, or `CLAUDE_CODE_PROCESS_WRAPPER` inside the `env` block. The name goes on the macOS or Linux machine where the session runs, and Claude Desktop's configuration needs `claudeCodeProcessWrapperEnabled` set to `true`.

She should be careful when creating the settings. New Claude Code managed settings can replace Claude Desktop's policy, the sandbox included, so she follows Anthropic's procedure titled "Add a key to Claude Code managed settings" when adding the launcher.